Archiving one thread of a Claude Managed Agents session on Claude Platform on AWS is done with `POST /v1/sessions/{id}/threads/{id}/archive`. Granting `ArchiveSession` for that call is a mistake, just as granting `DeleteSession` does not authorize `DELETE /v1/sessions/{id}/resources/{id}`. IAM groups both calls with the other writes inside a session: posting to `/v1/sessions/{id}/events`, and posting to `/v1/sessions/{id}/resources` or `/v1/sessions/{id}/resources/{id}`. Each is logged in CloudTrail as a Data event, and the action that an IAM policy must allow for any of them is `UpdateSession`.